`model_binding_mismatch` points to a change of `model`, not to an edited history. It is the name under which the Claude API reports preserved thinking's model check, which asks whether the model now reading a replayed thinking block reads blocks from the model that produced it. The prefix check is a separate test of whether the conversation before the block is unchanged, and `model` is not among the things it compares.